Why would a parser that worked with Claude Haiku 4.5 suddenly grab something other than the answer on Claude Haiku 5.5, when the request never asked for thinking? The first position in the response may now hold a `thinking` block, and there may be several of them before the answer arrives. The parser should check each block's `type` and stop assuming an order. The reason for the shift is adaptive thinking, which Claude Haiku 5.5 turns on by default.